An operations leader has seen a few teams move much faster with AI once senior executives backed them personally. He cannot assign an executive to every team, so he asks how the gains could spread.

DoorDash had not solved this yet either. In an "Office Hours with Boris Cherny" conversation, co-founder Andy Fang described giving chosen teams executive, VP-level sponsorship and a token budget, and said this had worked really well to make people feel safer. He then added, "We're still trying to figure out how to scale that."

Fang did describe what he would ideally like to happen. As success examples crop up, DoorDash would share the written artifacts from them, meaning write-ups of what the teams did, with various leaders. People could then try to adopt the practices organically.